Grafana Labs has worked since 2014 on how organizations visualize and understand their data. Its observability stack includes Grafana for visualization, Mimir for metrics, Loki for logs, Tempo for traces and Pyroscope for continuous profiling. Anthropic's case study on the company says that businesses worldwide rely on these tools to monitor critical systems. Grafana Labs also builds Grafana Assistant, which is powered by Claude.